A platform engineer at a media company reaches Claude through Google Cloud (Anthropic managed). Asked for a list of the organization's Workspaces, Ingrid wants to produce it with the gcloud tooling she already works with.

The List Workspaces endpoint is available on Google Cloud (Anthropic managed) through `claude.googleapis.com`, authenticated with a gcloud access token:

```bash
curl https://claude.googleapis.com/v1/projects/$ANTHROPIC_GOOGLE_CLOUD_PROJECT/locations/global/claudeOrganization/invoke/v1/organizations/workspaces \
    -H 'anthropic-version: 2026-10-21' \
    -H "Authorization: Bearer $(gcloud auth application-default print-access-token)"
```

The URL has two parts. The first names her project through `ANTHROPIC_GOOGLE_CLOUD_PROJECT` and continues with `/locations/global/claudeOrganization/invoke`. The second is the usual endpoint path, `/v1/organizations/workspaces`. For the credential, the shell runs `gcloud auth application-default print-access-token` and places its output in the `Authorization` header as a bearer token. The call also sends `anthropic-version: 2026-10-21`, a header that is optional for this endpoint.